Anthropic's directory, at claude.ai/directory, is the catalog that people browse on claude.ai and in Cowork when they want to add plugins and connectors. A plugin listed there also reaches Claude Code users. Authors submit their plugins from the developer portal at claude.ai/directory/manage, and the Submit a plugin page on claude.com walks through that portal.